A support operations manager named Tobias is deciding whether his agents should use Claude for handoffs to other teams. Before approving it, he wants to know what happens between the agent's request and the finished document, and in what order.

The customer-escalation skill in Anthropic's customer-support plugin has Claude follow a seven-step workflow:

1. Understand the issue.
2. Gather context.
3. Assess business impact.
4. Determine the escalation target.
5. Structure reproduction steps.
6. Generate the escalation brief.
7. Offer next steps.

The fifth step applies to bugs, so a feature request does not call for it. The escalation brief, the structured document for engineering, product, or leadership, comes sixth, after context, impact and target have been worked out. An agent starts the sequence by typing `/customer-escalation` and an issue description.